A brewery's monitoring agent reads tank temperatures through a custom sensor tool. Out of habit, the Python loop echoes Claude's tool request back before attaching the reading, and that step now errors.

The agent runs on a message thread, a Claude API beta in which the server already holds the conversation, Claude's last reply included. After a response containing `tool_use`, the continue request needs only a `user` message holding the `tool_result` blocks that answer it, with `previous_message_id` set to that response's `id`:

```python
follow_up = client.beta.messages.create(
    model="claude-opus-5-6",
    max_tokens=1024,
    messages=[{"role": "user", "content": tool_result_blocks}],
    thread={"type": "continue", "previous_message_id": response.id},
    betas=["message-threads-2026-08-12"],
)
```

Starting `messages` with the previous response returns an error. Leave `tools` out as well, because the thread keeps the definitions from its create request. The next round continues from `follow_up.id`.